After long lunch breaks, the maker of a bird-sighting log app sometimes finds she has to sign in through the browser again. She has Claude Code run `ant` commands for her with its Bash sandbox turned on.

The `ant` CLI is Anthropic's command-line tool for the Claude API, and `ant auth login` gives it a short-lived OAuth token. With Claude Code's Bash sandbox on, a sandboxed `ant` call can't save a renewed token, which may force a new sign-in.

She can avoid that. `ant auth status` shows an `expires` time. Once it has passed, she types this into Claude Code before letting it run any other `ant` call:

```sh
! ant models list
```

The leading `!` runs the command outside the sandbox, where the limit on saving the renewed token does not apply.